An orchestra's program-note assistant has two small services. One adds and removes background documents about composers; the other only browses and fetches them. The developer has been running both with the same broad access and wants to separate them.

Files on Claude Models on Google Cloud (Anthropic managed) are guarded by four Google Cloud IAM permissions, which split along that same line.

The writing service needs `files.create` for `POST /v1/files` and `files.delete` for `DELETE /v1/files/{file_id}`. Only `roles/claude.user` and `roles/claude.admin` hold these, so `roles/claude.user` is the narrower predefined choice.

The reading service needs `files.list` for `GET /v1/files` and `files.get` for `GET /v1/files/{file_id}` and `GET /v1/files/{file_id}/content`. All three predefined roles hold these, so `roles/claude.viewer` suffices. Because `files.get` covers content as well as metadata, the reading service can download every document it fetches. Both grants go on the Google Cloud project.